**Why is our product manager being pulled into an application that came from a vendor's link?**

Because the application for zero data retention or Enterprise Frontier Safeguards (EFS, in beta) asks about Claude use beyond that vendor's tool. Product has to say whether people outside your company use a product you built on Claude and whether those people can prompt the model, and it provides a link to the product with a short description. Cloud admins get a similar request. They collect the IDs of your other Claude organizations and of the AWS accounts, Azure subscriptions, and Google Cloud projects that use Claude. For Google Cloud, Anthropic wants the project numbers.